**Q: Am I right that there's no separate switch for dynamic filtering, and it's just on if I use the new Claude search tools?**

A: Yes, under the conditions Anthropic stated on February 17, 2026. Dynamic filtering, in which Claude writes and runs code to filter search results before loading them into context, is turned on by default when the new web search and web fetch tools are used with Claude Sonnet 4.6 and Opus 4.6 on the Claude API. Anthropic also said that for complex web search queries, such as sifting through technical documentation or verifying citations, users can expect performance improvements similar to those it measured on the BrowseComp and DeepsearchQA benchmarks.